**Choosing among the Lyrenth plugin's three tools**

The Lyrenth plugin, available in the Claude marketplace, converts public URLs into AIDocuments. An AIDocument is Lyrenth's term for a web page rendered as clean Markdown, with its title, description and structure kept and its navigation and boilerplate removed. The plugin has three tools, and the choice among them depends on how many pages are wanted and whether the question is about pages at all.

| Need | Tool | What it does |
|---|---|---|
| A single web page | `read_url` | Reads one page |
| Several web pages | `read_urls` | Batches up to 20 URLs in a single call |
| The state of the account | `check_usage` | Reports plan tier, credits used, credits remaining and the reset date |

**When there is one URL,** `read_url` is the tool built for the job.

**When there is a list,** `read_urls` handles it in one call as long as the list holds no more than 20 URLs. The batch tool isolates errors per URL. If one address fails, that failure does not block the rest of the batch.

**When the question concerns credits,** neither reading tool is the one to call. The `check_usage` tool answers four things: which plan tier the user is on, how many credits have been spent, how many are left, and the date of the reset.